`null` is the explicit value for "no restriction" in `allowed_domains` or `blocked_domains` on a Claude Managed Agents `web_search` or `web_fetch` entry. Leaving the field out has the same effect. An empty array does not: `[]` returns a 400 `invalid_request_error`, since a list needs 1 to 64 domains, with no duplicates, each 1 to 255 characters long. The tool then has no list of its own, but organization domain restrictions and an environment's `limited` networking still apply.

```json
{
  "type": "web_search",
  "name": "web_search",
  "enabled": true,
  "allowed_domains": null
}
```